`net/http`, from Ruby's standard library, is the HTTP transport of the Anthropic Ruby SDK: it carries the SDK's requests to the Claude API. Connection pooling is handled by a separate piece, the `connection_pool` gem. Alongside this networking layer, the SDK includes comprehensive types and docstrings in three formats, which are YARD, RBS, and RBI.